**Weird one: I cancelled an MCP request and then a result for it showed up anyway. Server bug?**

Not necessarily. The Model Context Protocol (MCP) specification, version 2026-07-28, anticipates this. Because of network latency, a cancellation notification may reach the server after processing has completed, and possibly after the response has already been sent. Your cancel and the server's result can simply cross in transit.

Both the client and the server MUST handle these race conditions gracefully. On your side the guidance is specific: the client SHOULD ignore any response to the cancelled request that arrives afterward. Discard the late result and carry on.